A freelance consultant receives a Claude Code plugin from a client as a compressed archive. The next day the client posts a newer build online and sends only a link. He wants to try each version without unpacking files by hand.

Two consecutive releases cover both cases. Claude Code 2.1.128 made `--plugin-dir` accept `.zip` plugin archives in addition to directories, so he can pass the file on his disk straight to that flag. Claude Code 2.1.129 then added a flag for archives that live online:

```
--plugin-url <url>
```

It fetches a plugin `.zip` archive from a URL for the current session. For the emailed file he uses `--plugin-dir`, and for the link he uses `--plugin-url`, keeping in mind that the fetch is for that session.